Omar, a developer at a bike manufacturer, is preparing to give Claude access to some repositories for the firmware team in Slack. He wants to create the container first, and he asks whether doing so opens anything up straight away.

It does not. In the Claude Tag beta API, the container is a Bundle, which can hold Plugins, GitHub repositories, credentials and domains. Create Bundle makes one:

```
POST /v1/organizations/claude_tag/bundles
```

The new Bundle grants nothing and is not attached to anything, so Omar can create it ahead of time and fill it later through separate requests such as Update Bundle Repositories. There is a ceiling to watch: the request returns 400 if the organization already has 400 or more Bundles.